**I assume that if I ask Claude to audit my Campaign Monitor draft, it will go in and fix whatever it finds. Correct?**

No, the audit leaves your draft untouched. When you ask the Campaign Monitor plugin for Claude something like "Audit my latest draft against email best practices," it checks the draft and flags issues without changing anything. The kinds of issue it raises include subject line length, missing preview text, and problems with links and images. The audit is meant as a check before you send, so you get a list of flagged problems while the campaign stays exactly as you wrote it.